**Case study: a custom tool runner restarts while a Managed Agents call is pending**

A Python process executes custom tools for a Claude Managed Agents session, without async tools. It restarts during a deployment, and the session waits with `stop_reason: requires_action`, meaning that a call needs an answer from the client.

The team's first attempt was to send a `user.message` saying the runner was back. That returned a 400. The server normally queues user events and processes them in order, so `client.beta.sessions.events.send()` can be called at any time. At `requires_action`, and also at `budget_reached` (a session paused at its budget), only settle events such as `user.custom_tool_result` are accepted. With async tools, a session waiting on the client usually does take a `user.message`.

The runner had to find the pending call. It opened the stream before listing history, then merged the two by event ID:

```python
stream = client.beta.sessions.events.stream(session_id=session_id)
history = client.beta.sessions.events.list(session_id=session_id)

seen = set()
for ev in history:
    if not ev.processed_at:
        continue
    seen.add(ev.id)
    yield ev
for ev in stream:
    if ev.id not in seen:
        seen.add(ev.id)
        yield ev
```

These lines form the body of a generator function. History events lacking `processed_at` are passed over because they are still queued and will arrive on the stream once processed.

The history held three calls. The first had a result, so the runner left it alone. The second had no result, but the runner's own record showed it as started, so it was not started again. The third had neither a result nor an entry in that record, so the runner started it and replied with `user.custom_tool_result`.